Testers of a board-game rules helper file the same bug twice: the answer starts appearing, freezes, then resumes. It happens only when a player links a publisher's rulebook. The developer is about to add code that cancels and resends any reply that stalls.

This freeze is expected behavior. The app streams Messages API responses and uses the web fetch tool, which retrieves webpages and PDFs. Fetch events are part of the stream, and the stream pauses during content retrieval.

The pause has a recognizable position. It follows the `content_block_delta` event of type `input_json_delta` that streams the URL for the `server_tool_use` block named `web_fetch`. It ends when a `content_block_start` event brings the `web_fetch_tool_result` block, after which Claude's response continues. A gap between those two events is normal, so the app can show a loading indicator there instead of restarting the request.